Claude for PowerPoint, Anthropic's add-in for Microsoft PowerPoint, can work on several slides at the same time. It treats the first slide it builds as a style guide for the rest of the deck. Anthropic described this capability on December 16, 2026, among the deck-building improvements in its post "Advancing Claude for Microsoft 365".